# Exercise: predict the content type of each upload

Each value below is passed as `file` to `client.files.upload({ file })` in the Anthropic TypeScript SDK. Assume these imports:

```typescript
import fs from "node:fs";
import Anthropic, { toFile } from "@anthropic-ai/sdk";
```

State the content type that the SDK sends.

1. `new File(["my bytes"], "file.txt", { type: "text/plain" })`
2. `fs.createReadStream("/path/to/file")`, where the file contains JSON
3. `await toFile(fs.createReadStream("/path/to/file"), undefined, { type: "application/json" })`
4. `await fetch("https://somesite/file")`
5. `await toFile(new Uint8Array([0, 1, 2]), "file", { type: "text/plain" })`

## Answers

1. **`text/plain`.** A web `File` passed directly keeps the type it was constructed with.
2. **`application/octet-stream`.** The SDK accepts an `fs.ReadStream`, but a stream carries no type, and this is the value used for any untyped upload.
3. **`application/json`.** This is item 2 corrected. The `toFile` helper wraps the stream, and its options object supplies the type.
4. **Whatever type the `Response` already has.** The code alone does not reveal it. A `Response` from the built-in `fetch` can be uploaded as it is, and the SDK forwards its existing content type.
5. **`text/plain`.** In-memory bytes go through `toFile` with three arguments: the data, a file name and the options holding `type`. A `Buffer`, such as `Buffer.from("my bytes")`, is passed the same way.

The five cases reduce to two rules. An object's existing type is sent as it stands, and a missing type becomes `application/octet-stream`. To pick the type yourself, set `type` in `toFile()` or in `new File()`.